**Using your own per-model rates in the cost estimate**

An organization whose rates differ from Anthropic list price can have the Usage page of Claude Desktop on 3P (third-party) estimate with its own figures. Each model needs a `name` plus four USD-per-million-token rates: `inputPerMtok`, `outputPerMtok`, `cacheReadPerMtok`, and `cacheWritePerMtok`, the last serving both 5-minute and 1-hour prompt-cache writes. None is optional. The name may be a model ID from the model list or any other ID or alias the provider serves. One built-in Claude ID is enough for its dated and provider forms. The entries form the `inferenceModelPricing` array (since version 1.37937.0), which works only with `inferenceModelPricingEnabled` on.